**Q: I want to stitch together the history of one GitHub integration across enable, edit and disable events. What key should I join on?**

Join on `integration_id`. The Compliance API activities `claude_github_integration_created` (enabled), `claude_github_integration_updated` (configuration changed) and `claude_github_integration_deleted` (disabled), all returned by `GET /v1/compliance/activities`, each identify the GitHub integration with this string. It is a tagged ID that looks like "claude_sync_source_01HX...", so don't be thrown by the `claude_sync_source_` prefix having no mention of GitHub. The field is non-optional in all three types, which makes it a sturdier key than `organization_name` or `repository_name`, both of which are optional and can be null.